**Output of a visual asset audit in Claude Cowork**

A visual asset audit run with Claude Opus 5.5 in Claude Cowork returns three things. The first is a grouped violation list in which each item gives the filename, the issue, the guideline value versus the asset value, and a confidence rating. The second is a count of compliant assets. The third is a short "less certain" block that identifies the items worth opening yourself.